A data analyst at a bank is asked where applicants request live help and how many go on to submit, and he needs to know what the page would record. The Form Completion Assistant quick start in the partner-built Zoom plugin, in Anthropic's knowledge-work-plugins repository, sends four analytics events through `trackEvent`, a function the app defines. `form_help_requested` fires from the help button with the form type and step. `form_assistance_started` and `form_assistance_ended` fire on the Zoom Cobrowse SDK's `agent_joined` and `agent_left` events. `form_completed` fires on submit with a `hadAssistance` flag and the step count.

```javascript
trackEvent("form_help_requested", {
  formType: "loan_application",
  step: currentStep
});

trackEvent("form_completed", {
  hadAssistance: sessionRef !== null,
  steps: currentStep
});
```

The flag is computed as `sessionRef !== null`, and the sample assigns `sessionRef` when the SDK initializes successfully.